Federated tokens, the short-lived Anthropic access tokens that Workload Identity Federation returns in exchange for a workload's signed JWT, are treated like API keys for rate limiting and usage attribution. Each token is scoped to one workspace. Claude API requests made with it follow that workspace's rate limits, and the usage they generate is attributed according to that same workspace.